Reaching Claude Models on Google Cloud (Google managed) from a Go application involves a context, a region and a project ID. If you also have credentials to pass in, the Anthropic Go SDK function to use is `vertex.WithCredentials(ctx, region, projectID, creds)`. The alternative with no credentials argument is `vertex.WithGoogleAuth(ctx, region, projectID)`. Either function becomes available after importing `github.com/anthropics/anthropic-sdk-go/v2/vertex`.